Every Monday morning, a logistics company's operations developer watches requests stall because her app uses up its allowance of incoming tokens each minute. Most of those tokens are the same shipping handbook, already stored through prompt caching, which reuses context between API calls.

Anthropic's cache-aware rate limits, announced on March 13, 2025, changed how that allowance was counted. For Claude 3.7 Sonnet on the Anthropic API, prompt cache read tokens stopped counting against the Input Tokens Per Minute (ITPM) limit. Tokens read from her cached handbook no longer used up that limit, so by optimizing her use of prompt caching she could get more throughput from her existing ITPM limit. One ceiling did not move: Anthropic said the Output Tokens Per Minute (OTPM) rate limit remained the same.